A developer at a bicycle parts shop has cloned an example shopping assistant and is copying files one at a time into his own project, renaming things to match the shop's catalog and cart services. He keeps flipping between the two codebases to check that he has kept the design intact.

The example is Claude for commerce, Anthropic's open-source blueprint for shopping and merchant agents, and it ships with a tool for this job: a Claude Code plugin. The plugin reads the cloned repository as its reference and builds a commerce agent against your own systems.

He keeps his clone of github.com/anthropics/commerce-agents, installs the plugin by following the instructions in the repository README, and works through its commands in Claude Code, beginning with `/scaffold-commerce-agent`. The blueprint is a reference implementation to fork and adapt, not a supported product or hosted service.